**My email tool sent half a sentence**

*The `body` argument ended mid-word, yet the call passed schema validation and my code fired it off. The tool has `strict: true`. Shouldn't that have been caught?*

Schema validation can't catch this case. A string that ends mid-word is still a string, so the call can match its schema while being unfinished. When a Claude API response ends at a stop sequence, a refusal, or the context window limit, it can keep a cut-off strict tool call as long as that call matches, and a value inside it can be incomplete.

The check that your code is missing is the stop reason. Execute tools only on `stop_reason: "tool_use"`, and leave the calls unexecuted with any other value, however valid they look.